A status of 4 means that a Zoom Meeting SDK client is reconnecting, and 3 means that it is disconnected. The remaining codes are 1 for connecting and 2 for connected. This mapping appears in the REST API + Meeting SDK example (Pattern 3) of the partner-built Zoom plugin in anthropics/knowledge-work-plugins, as a comment in the listener for the event that reports these codes, `onMeetingStatus`.

```javascript
// status: 1=connecting, 2=connected, 3=disconnected, 4=reconnecting
```